For governing law and jurisdiction, Anthropic's triage-nda skill (legal plugin, knowledge-work-plugins repository) runs three checks on a non-disclosure agreement (NDA). First, the NDA should name a well-established commercial jurisdiction. Second, its governing law and its jurisdiction should be consistent, meaning in the same or related jurisdictions. Third, a standard NDA should not impose mandatory arbitration; the skill's stated reason is that litigation is generally preferred for NDA disputes.